**`tools` and `toolChoice` in `sampling/createMessage` (MCP)**

The `tools` array in the params of a Model Context Protocol (MCP) `sampling/createMessage` request lets the client's LLM use tools during sampling, the feature through which a server obtains LLM generations via the client. An optional `toolChoice` object can accompany it. A server MUST NOT send such a request unless the client has declared the `sampling.tools` capability:

```json
{
  "_meta": {
    "io.modelcontextprotocol/clientCapabilities": {
      "sampling": { "tools": {} }
    }
  }
}
```

Sampling is deprecated as of protocol version `2026-07-28`. New implementations SHOULD NOT adopt it, and existing ones SHOULD migrate to integrating directly with LLM provider APIs.